The zero data retention (ZDR) step of user profile setup on the Claude API applies to an organization that offers ZDR to its end customers in promptable offerings on certain models. End customers are those who use Claude through the organization's product or platform. The organization first accepts terms that cover their traffic. After that, it checks which end customers are eligible and splits its traffic into workspaces.